Someone starting a community marketplace of Claude plugins wants every incoming pull request checked automatically and needs to know what the job looks like.

The README of the `validate-plugins` action in anthropics/claude-plugins-community gives a PR example. The job has `contents: read` permission, checks out the repository with `actions/checkout@v4` and `fetch-depth: 0`, and then calls the action:

```yaml
jobs:
  validate:
    runs-on: ubuntu-latest
    permissions:
      contents: read
    steps:
      - uses: actions/checkout@v4
        with:
          fetch-depth: 0
      - uses: anthropics/claude-plugins-community/.github/actions/validate-plugins@<PINNED-SHA>
        with:
          marketplace-path: .claude-plugin/marketplace.json
```

The placeholder `<PINNED-SHA>` must be replaced with a commit SHA. The action is always pinned that way and never to `@main`. The value passed to `marketplace-path`, which locates the file listing the plugins, is also that input's default.